A game developer on a Mac keeps third-party libraries as Git checkouts inside her project. She wants Claude Code's sandboxed commands to fetch one into `vendor/lib`, and also to create a fresh repository in `lib`.

The setting `sandbox.allowNewRepositories` covers both jobs. It lets sandboxed commands on macOS clone or create a Git repository in a new folder up to two levels inside the working directory. `lib` is one level deep and `vendor/lib` is two. A path that starts with a dot, such as `.build/lib`, stays blocked even with the key on.

The key is a Boolean that defaults to `false` and requires Claude Code v2.1.346 or later. Its scope is user or managed settings, so she sets it to `true` in `~/.claude/settings.json`, or her organization deploys it. Turning it on weakens the sandbox.